# Placement checklist for Claude Code authentication keys

Claude Code reads settings from user (`~/.claude/settings.json`), project, local and managed files, and organizations can also use MDM policies, server-managed settings and policy helpers. An authentication key in the wrong place can be ignored, so check these three before deploying.

**`forceLoginMethod`** restricts login to `"claudeai"`, `"console"` or `"gateway"`.

- [ ] Any settings file can hold the key.
- [ ] The value `"gateway"` is honored only from the same sources as `forceLoginGatewayUrl`. Those are `managed-settings.json`, the macOS plist or Windows HKLM registry, or a policy helper. On a machine with none of those, v2.1.295 or later also reads user settings.

**`customHeadersHelper`** (v2.1.341 or later, unset by default) runs an absolute executable path or shell command line to generate gateway headers.

- [ ] It sits in user or managed settings, not project or local.
- [ ] If managed settings set `ANTHROPIC_CUSTOM_HEADERS`, only a managed copy of the key takes effect.
- [ ] To take precedence over server-managed settings, the command shares a managed settings file or MDM policy with `forceLoginGatewayUrl`.

**`enforceAnthropicSignIn`** (v2.1.329 or later) requires a claude.ai or qualifying Enterprise Admin Console sign-in, and it also stops Claude Desktop sessions on a cloud provider or gateway.

- [ ] It is in a managed settings file, where it applies even beneath server-managed settings, or in the MDM policy when the machine has one.
- [ ] It is not placed in server-managed settings, HKCU, or policy helper output, since Claude Code ignores it in all three.

```json
{
  "forceLoginOrgUUID": "xxxxxxxx-xxxx-xxxx-xxxx-xxxxxxxxxxxx",
  "enforceAnthropicSignIn": true
}
```